**Q: I'm new to the Zoom API. I want to list our Zoom Room locations, look at one location's profile, edit it, and move it under a different parent. Which permissions is that?**

Those four operations map to three granular OAuth scopes, the permission strings listed for individual Zoom API endpoints. Per the Zoom plugin's reference in Anthropic's knowledge-work-plugins repository:

- "List Zoom Room locations" uses `zoom_rooms:read:list_locations:admin`.
- "Get Zoom Room location profile" uses `zoom_rooms:read:location:admin`.
- "Update Zoom Room location profile" uses `zoom_rooms:update:location:admin`.
- "Change the assigned parent location" also uses `zoom_rooms:update:location:admin`.

Each scope is also listed with `:master` in place of `:admin`. Editing a profile and moving a location share one update scope, but listing locations and getting a profile have separate read scopes.